At a weekend hackathon, a team wants Claude to operate a desktop flashcard editor. By Saturday noon they have half a screen-capture script, no container and no way to follow what the agent does.

Anthropic's computer use reference implementation already has those pieces as a complete working example of the computer use tool. It lives at github.com/anthropics/claude-quickstarts in the `computer-use-demo` directory and contains:

- A containerized environment suitable for computer use, defined by a `Dockerfile`.
- Implementations of the computer use tools, in `computer_use_demo/tools`.
- An agent loop in `computer_use_demo/loop.py`, which calls the Claude API and runs the tools Claude requests.
- A web interface for the container, the loop and the tools.

To run it with `computer_toolset_20260801`, the team chooses a model that supports that toolset and then selects it under **Tool Versions** in the web interface's sidebar.